**Why is there no token in the `auth` object?**

*The sample response for archiving a vault credential on the Claude API says the auth type is a static bearer, yet I see no bearer token anywhere. Was it cut off?*

Nothing was cut off. A vault credential's sensitive fields are never returned in responses, so the secret is absent by design. In Anthropic's example response for the beta Archive a Credential endpoint (`POST /v1/vaults/{vault_id}/credentials/{credential_id}/archive`), the `auth` object contains two fields:

```json
"auth": {
  "mcp_server_url": "https://example-server.modelcontextprotocol.io/sse",
  "type": "static_bearer"
}
```

Here `type` is `"static_bearer"`, and `mcp_server_url` holds the address of an MCP server, `https://example-server.modelcontextprotocol.io/sse`. The `auth` object sits inside the returned `BetaManagedAgentsCredential`, next to fields such as `id` and `vault_id`.